For private investment workflows that depend on portfolio analytics and reporting data, the Claude marketplace lists a connector that provides programmatic access to that data. Its stated aim is to let users interact with their own data directly in Claude. That connector is Chronograph, and the data it reaches is the user's Chronograph data.